Half the useful commands in a marathon results compiler started bouncing once its developer adopted Anthropic's example validator for Claude's shell requests. That Python check for the Claude API's bash tool (`bash_20250124`) tokenizes with `shlex.split`, allowlists the first word and rejects any later token in this set:

```python
SHELL_OPERATORS = {"&&", "||", "|", ";", "&", ">", "<", ">>"}
```

It therefore refuses spaced `&&` chaining, pipes and redirection, which other bash tool examples rely on. `cat finishers.txt | wc` is rejected. Yet `cat finishers.txt|wc` is accepted, because an operator attached to a word stays inside that token. The check is both too tight for this workflow and too loose to enforce anything. The developer has to decide which commands and operators the compiler permits, adjust the check to match, and run the whole session in a container or virtual machine, which is the actual control.